A museum's audio-guide tool has an agent draft scripts for every gallery at once, under a fixed spending limit. The developer's alert fires on `budget_reached`, yet one afternoon all work froze and the session reported `requires_action`.

Both are normal in Claude Managed Agents. The drafting is done by workflow runs (dynamic workflows, beta), which are executions of an agent-written program whose agents work in session threads. When a session reaches its budget, every open run pauses and the session reports `idle` with `budget_reached`. If a tool call is also waiting on the client, it reports `idle` with `requires_action` instead, so the alert has to consider both values.

The final spend can land above the cap. Each thread completes the model request it had already started, so a run can pass the budget by one request per working thread. The developer leaves a margin for that.